`--shutdown-drain-sec <n>` sets how the Claude Code self-hosted orchestrator, which spawns on-demand runners, reacts to `SIGTERM`. It stops polling for spawn requests and gives running `spawn-runner` hooks and any unanswered poll up to `<n>` seconds to finish before stopping what's left. At the default of `0`, running hooks stop immediately. The maximum is `3600`, enforced at startup. The flag requires Claude Code v2.1.299 or later, and self-hosted environments are in public beta on Team and Enterprise plans.

```bash
claude self-hosted-runner orchestrator --hooks-dir ./hooks --shutdown-drain-sec 90
```